**Troubleshooting: cache hits dropped in a long Claude conversation that uses thinking**

**What you observe.** A multi-turn application on Claude Opus 5.5 uses thinking (reasoning before the answer) together with prompt caching. After a deployment, earlier turns stop being served from the cache and input spend climbs.

**Why the loss is expensive.** Claude Opus 5.5 keeps thinking blocks from earlier turns. Reasoning that was billed as output when it was produced is sent through again on the next turn as input, alongside the previous prompt and answer. Prompt caching lowers that repeat charge by billing those turns, thinking included, at the cache read rate, a price that differs by model. A miss forfeits that rate.

**Suspect 1: the thinking settings changed.** The cache keeps matching only while the thinking settings stay the same. Compare consecutive requests in one conversation and look for code that varies those settings from turn to turn. Hold them fixed for the length of the conversation.

**Suspect 2: thinking block clearing was switched on.** This control removes thinking blocks from earlier turns to cut spend. Its side effect is that the cache misses from the first cleared block onward. Claude also no longer has the removed reasoning to draw on.

**Weighing the second case.** Clearing does save something real, because only blocks that remain in the context are billed as input, and a block the API strips or drops costs nothing. Set that saving against the missed cache and the lost reasoning before deciding whether to keep clearing enabled.

**If you recently changed models.** Each model has its own rule for which earlier thinking blocks it keeps, so the amount of thinking carried in the history may have shifted as well.